Nine export formats are on offer when a set of references needs to become an exportable bibliography. A user who wants BibTeX or RIS can have either, and the other options are CSL JSON, RefWorks, MEDLINE, Zotero RDF, CSV and EndNote in two variants, XML and Refer. These exports come from Scholar Sidekick, a scholarly citation plugin in the Claude marketplace, whose tool for the task is `exportCitation`.